Rebuilding a leaf from an Activity Feed event means using only the fields that make up a leaf of the Access Transparency transparency log (beta). The event's own position in the log is not one of them. That position is assigned when the event is appended, and it is used to request the inclusion proof from the Compliance API. So when assembling the leaf's bytes, ignore `transparency_log_leaf_index`.